Picking the summary out of a Claude API response means finding the first content block whose `type` is `"text"`. In Anthropic's Python example, that response comes from Claude Opus 5.6, which is given a real estate legal analyst role through `system` and a single user message, `prompt`, holding both instructions and agreement. These lines, shown with default values filled in, form the core of `summarize_document(text, details_to_extract, model="claude-opus-5-6", max_tokens=16000)`.

```python
client = anthropic.Anthropic()

response = client.messages.create(
    model="claude-opus-5-6",
    max_tokens=16000,
    system="You are a legal analyst specializing in real estate law, known for highly accurate and detailed summaries of sublease agreements.",
    messages=[
        {"role": "user", "content": prompt},
    ],
)

summary = next(block.text for block in response.content if block.type == "text")
```